**`telemetry_destinations.workspaces.add` and `.remove` (Anthropic Python SDK, beta)**

`client.beta.organization.telemetry_destinations.workspaces.add(workspace_id, *, destination_id)` adds a workspace to a telemetry destination and returns a `BetaTelemetryDestinationWorkspace`, calling POST /v1/organizations/telemetry_destinations/{destination_id}/workspaces/{workspace_id}. `remove(workspace_id, *, destination_id)` sends DELETE to the same path and returns a `BetaDeletedTelemetryDestinationWorkspace`. For both of these beta methods in the Anthropic Python SDK, `workspace_id` is the first argument and `destination_id` is keyword-only, so it must be passed by name. Here `client` is the SDK client.

```python
client.beta.organization.telemetry_destinations.workspaces.add(
    workspace_id, destination_id=destination_id
)
client.beta.organization.telemetry_destinations.workspaces.remove(
    workspace_id, destination_id=destination_id
)
```